A compliance officer reading rebalance files wants to know what each percentage was measured against, and she loses time when the summary names one yardstick and the memo words it differently. The portfolio-rebalance-review skill in Anthropic's Claude for Financial Advisors plugin is written to prevent that mismatch. It tells Claude that every drift, risk and concentration figure carries its governing reference, meaning the standard the figure is compared with, such as a band in the client's investment policy statement (IPS). Claude is to name the reference once, exactly as the Data Note of the drift analysis labels it. That same string is then reused wherever a figure appears: in the Step 2 drift tables, in the Step 5 rebalance rationale memo and in the Step 6 Executive Summary. The stated reason is that a figure and its reference then can't drift apart between parts of the review.